The cold-start-interview skill of the employment-legal plugin (anthropics/claude-for-legal) specifies what Claude writes when a user pauses setup. A partial configuration goes to `~/.claude/plugins/config/claude-for-legal/employment-legal/CLAUDE.md`, with this comment at the top:

```
<!-- SETUP PAUSED AT: [section name] — run /employment-legal:cold-start-interview to resume -->
```

Unanswered fields in that file get `[PENDING]` markers, which the skill keeps distinct from `[PLACEHOLDER]` markers.